With a customer-managed key (CMEK) on Claude Platform, Anthropic encrypts a workspace's data using a key in your own key management service. When that service is unreachable, any records that Anthropic can't encrypt during the outage aren't kept. Data stored before the outage is unchanged. CMEK is available through Enterprise Frontier Safeguards, currently in beta, or through Enterprise Data Controls.